**Q: AIG's software engineers all have Claude Code already, right?**

That goes further than Anthropic's case study on AIG does. The case study says AIG was exploring providing its software engineers with access to Claude Code, so it describes something under exploration and not a completed rollout. The arrangement AIG was looking at would deploy Claude Code through Claude Enterprise, together with the governance controls that a regulated insurer requires. This exploration came in addition to AIG's use of Claude in Underwriting by AIG Assist and Claims by AIG Assist.